Computer use, a beta feature of the Claude desktop app, lets Claude work in other apps and programs by using the screen, mouse, and keyboard. It has to be turned on in Settings. From then on, Claude uses computer use on its own when a task needs it, or when the user asks for it directly. While it works, Claude is the one moving the cursor and typing.